`/v1/organizations/analytics/cost`, part of Claude Platform's beta Usage and Cost Analytics API, is the only endpoint that reports today's dollars, and it does so only up to its `data_refreshed_at`, the point where complete data ends. The legacy `GET /v1/organizations/cost_report` can't fill this role, being a daily report that stops at the last UTC midnight. It also omits Priority Tier costs, unlike the legacy `usage_report/messages`.